# Team policy: using the Claude Console alongside `ant apply`

Our agents and deployments live as files and reach the Claude API through `ant apply`, a command of the `ant` CLI. It tracks resources in `claude-lock.json`. People still open the Claude Console, so these rules govern how the two meet.

**Rule 1. Bring prototypes in by export.** An agent built in the Console enters the repository through **Export as code**. The download includes a `claude-lock.json` of its own, which is why applying it updates the Console-built resources and doesn't duplicate them.

**Rule 2. Change tracked resources through their files.** Editing, archiving or deleting one elsewhere blocks the next apply. The plan ends with `This plan cannot be applied:` and the reason, and the command exits with `refusing to apply`.

**Rule 3. Tell the team when you pause or unpause a deployment.** Either action counts as an outside edit. So does an automatic pause that the server makes after a failed run.

**Rule 4. Install CLI 2.18.0 or later.** Some earlier versions mistake the `async_tools` field of the deployment response for an edit and refuse a deployment that nobody changed. Starting with 2.18.0, the command refuses a deployment that was paused or unpaused since its last apply, whoever or whatever paused it.

**Rule 5. Treat `--force` as a single-use step.** It overwrites an outside edit or creates a replacement, and it overwrites colleagues' changes along the way. Confirm that there are none, then add the flag for that apply only. It doesn't unpause a deployment.